To get a new connector token for a tunnel from a shell, set `TUNNEL_ID` to the tunnel's `tnl_...` ID and `ANTHROPIC_API_KEY` to an API key, then run:

```bash
curl https://api.anthropic.com/v1/tunnels/$TUNNEL_ID/rotate_token \
    -H 'Content-Type: application/json' \
    -H 'anthropic-version: 2026-10-21' \
    -H 'anthropic-beta: mcp-tunnels-2026-06-22' \
    -H "Authorization: Bearer $ANTHROPIC_API_KEY" \
    -d '{}'
```

The old token then stops working for new connections, so restarted connectors need the returned one; existing connections continue. The command calls Rotate Tunnel Token in the Claude API's Tunnels API, a research preview that demands the `anthropic-beta` header shown and can change with no deprecation period.